**We'd like to skip the private networking work. I assume I can flip the Claude Gateway Terraform module for Cloud Run to public ingress and point Claude Code at it?**

No, that won't work, and the module offers no public-ingress option. The limit comes from the client: Claude Code's `/login` command rejects gateway hosts that resolve to public addresses. A gateway exposed publicly therefore could not serve any Claude Code clients, even if the service itself ran fine. The example in anthropics/claude-code (`examples/gateway/gcp/terraform`) defaults to `INGRESS_TRAFFIC_INTERNAL_ONLY` for that reason. Plan on reaching the gateway from inside the VPC, or through private-access networking that your operator or network team puts in place.